The too-good-to-be-true rule in the `/claude-api hillclimb` workflow sets the default reading of a surprisingly strong eval score for a Claude-powered app. Such a number counts as a measurement bug, and it keeps that status until a manual cross-check shows otherwise. The cross-check means working out the figure by hand from the per-instance values in `results.jsonl`. It is built into the process of iterating against the fixed eval as a regular step, so catching a false result does not depend on luck.